Dynamic filtering was added to the Claude API's web search tool and web fetch tool on February 17, 2026. It relies on code execution to filter the results that those tools return, and the filtering happens before the results reach the context window. The two benefits Anthropic gave for it were better performance and reduced token cost.